**`email_sent` listeners**

`email_sent` triggers a listener (event-driven TypeScript script) in the email-agent demo of Anthropic's claude-agent-sdk-demos repository when the user sends an email. The handler gets the sent message as an `Email`, along with the `ListenerContext`. In the demo's client tracker, mail whose `to` field contains "client" produces a notification and gets the label `client-sent`.

```typescript
export async function handler(email: Email, context: ListenerContext): Promise<void> {
  if (!email.to.includes("client")) return;

  await context.notify(`Sent to client: ${email.subject}`);
  await context.addLabel(email.messageId, "client-sent");
}
```